Signature checks on Zoom webhooks should work from the raw request body, and re-serializing the parsed JSON is something to avoid. In Express.js, the JSON middleware's `verify` option receives the body buffer, which can be attached to the request for later use. The sample handler in `setup-zoom-webhooks`, a skill of the Zoom plugin in anthropics/knowledge-work-plugins, does this and keeps `JSON.stringify(req.body)` purely as a fallback for a missing raw body.

```javascript
// Capture raw body for signature verification (avoid re-serializing JSON).
app.use(require('express').json({
  verify: (req, _res, buf) => { req.rawBody = buf; }
}));

// Inside the handler:
const body = req.rawBody ? req.rawBody.toString('utf8') : JSON.stringify(req.body);
```